# Reply to a proposal: searching an oversized repository for defects

You proposed four changes to our Claude Platform defect search, which covers more code than one context window holds. Here is my response to each, based on Anthropic's measurements.

**Orchestrator: yes, test it.** An orchestrator is a model that splits work and hands the parts to subagents. On work larger than one context window, subagents on the next model down cost about a third less than the orchestrator's model working alone at its default effort. No quality loss was measurable, and up to 25 subagents ran at once. The defect-search pairing was Claude Opus 5.5 with Claude Sonnet 5.5 subagents. Please do not extend that figure to our routine per-commit checks, because routine work has to be measured first.

**Advisor: not as a saving.** An advisor is a second model that the working model consults. On a coding benchmark it raised cost to about 2.1 times the model alone and added roughly 1.4 calls to each attempt. The coding gain was small enough that it may be chance, and chart reading got worse.

**Lower effort: only with an evaluation.** Effort is a per-request setting that trades cost for intelligence. On long coding tasks, `medium` came in about 30% to 52% below `high`, and `low` about two thirds below, with faster responses. The risk is quality: scores dropped by as much as 34 points depending on task and model, although one research agent lost 3.3.

**Batch API: yes, for work that can wait.** The Claude Batch API takes 50% off with no effect on quality and returns results within 24 hours. Our weekly summary reports fit that window.

These figures reflect list prices when measured, so confirm them on our own tasks.